**Approving only the plugin command that a `--json` run showed**

To install or update a Claude Code plugin while accepting precisely the command seen beforehand, a user can first run the operation with `--json`, which displays the command, and then accept that same command on a later run. This workflow arrived on September 14, 2026 in version 2.1.271 as an alternative to passing `-y`. It worked with both `claude plugin install` and `claude plugin update`, through the `--accept-command <sha256>` flag.